Picture a Workload Identity Federation rule for the Claude API that checks only the token's audience and its Microsoft Entra tenant ID. Any managed identity or service principal in that tenant passes, since each can request a token for the registered audience. A wildcard or partial-GUID `subject_prefix` authorizes the whole tenant in the same way. What the rule lacks is a match on the individual identity: `oid`, or the client ID claim `azp`/`appid`.